**A saved Sonnet 4.6 setting in Claude Code**

A Sonnet 4.6 model saved in Claude Code user settings might be changed to the `sonnet` alias on Pro, Max, and Ultra plans, for which Anthropic removed Sonnet 4.6 from the model list on December 17, 2026. After Claude Code makes that change, the next terminal start shows a notice like this:

```text
Your default is now Sonnet 5.6, as 4.6 left the model list
```